Kwame keeps a spreadsheet noting which websites each of his team's documentation agents is set up to read and what content token cap each has. The sheet keeps drifting out of date, and he wants a script to fill it from the real definitions.

For agents on Managed Agents (beta, `POST /v1/agents` on the Claude API with `anthropic-beta: managed-agents-2026-04-01`), those values sit on the `web_fetch` tool config in the `agent_toolset_20260401` toolset of the returned agent. It can carry `allowed_domains` and `blocked_domains`, each an array of strings, and `max_content_tokens`, an int32 number or null. All three are optional, so the script has to tolerate missing keys.

```python
for config in toolset["configs"]:
    if config["name"] == "web_fetch":
        allowed = config.get("allowed_domains")
        blocked = config.get("blocked_domains")
        max_tokens = config.get("max_content_tokens")  # may be None
```